**Will my Slack channels pick up Claude's reply mode from the workspace, like they do the model?**

No. `reply_mode` is the exception among the Claude Tag API settings (the API is in beta, for Claude Enterprise organizations only). It takes a reply mode object that controls how Claude takes part in the channel, and claude.ai labels it **How Claude participates**. Only the channel's own value applies: nothing comes down from the workspace or from your organization's Slack defaults, unlike `model`, where the nearest level's value is used. A channel that stores no reply mode has `null`. To give several channels the same reply mode, set it on each of them.